**Q: I changed a few options in Claude Code's `/config` menu, hit Escape to close it, and none of them stuck. Is that a bug?**

That is the intended behavior as of Claude Code 2.1.72, released March 10, 2026. That version assigned the keys in the `/config` menu as follows:

- **Escape** cancels your changes.
- **Enter** saves and closes the menu.
- **Space** toggles a setting.

By leaving with Escape, you discarded what you had changed. Open `/config` again, use Space to toggle the settings you want, and then press Enter to keep them. Save Escape for the times when you want to back out.